**Halfway through an agent run, my user asked for a lot more work. Can I raise the token budget I gave Claude, or do I have to start over?**

You can change it without restarting. A task budget (beta, Claude Messages API, header `task-budgets-2026-03-13`) is the advisory token allowance for a whole agentic loop. To change it, send a new `task_budget` in the top-level `output_config` of your next request. In Python:

```python
output_config = {
    "task_budget": {"type": "tokens", "total": 128000},
}
```

The change has a prompt caching cost. The budget forms part of the rendered prompt, so a request carrying the new value won't match cache entries that were created under the old value.